Anyone working out how @Claude reaches a GitHub repository has two settings to check, not one. Whether a session may read or write a repo depends on the repository permissions of an identity profile, while whether the repo is cloned automatically into a new session depends on the default source repos of an agent scope, such as a workspace or channel scope. The distinction, along with a caution that the pair is easily mixed up, comes from `config-guide`, a skill in the claude-tag-troubleshoot plugin published in the anthropics/claude-tag-plugins repository.